A data-migration tool has its agent change into a project folder and export a variable in the first command, and later commands assume both. Most runs work. Occasionally a command runs in the wrong folder, or the variable is empty.

In a Claude Managed Agents (beta) cloud environment with async tools, all the scripts of a thread share one shell. The working directory and environment variables can carry over from one `bash` call to the next, even across scripts, so another script may have changed them. The shell can also restart at any time, which makes this state unreliable.

The fix is to have each command set what it needs:

```bash
cd /work/migration && TARGET=staging ./migrate.sh
```

A command written this way doesn't depend on what an earlier call left in the shell.